**Q: What goes in the payload of the Zoom Meeting SDK signature?**

The Zoom plugin in anthropics/knowledge-work-plugins uses six fields in the signature payload of its Pattern 3 example (REST API + Meeting SDK events). `sdkKey` comes from the `ZOOM_SDK_KEY` environment variable. `mn` is the meeting number with every non-digit stripped by `replace(/\D/g, '')`. `role` is parsed to an integer, where 0 means participant and 1 means host. The remaining three, `iat`, `exp` and `tokenExp`, are Unix timestamps in seconds.

```javascript
const payload = {
  sdkKey: process.env.ZOOM_SDK_KEY,
  mn: String(meetingNumber).replace(/\D/g, ''),
  role: parseInt(role, 10), // 0 = participant, 1 = host
  iat,
  exp,
  tokenExp: exp
};
```

The backend signs this payload as a JWT, and the browser passes the result to the SDK when joining.